Turning a user's Zoom Team Chat input into a bot reply takes three steps in the Zoom plugin's webhook guide (partner-built, in Anthropic's knowledge-work-plugins repository). First the text in `cmd` goes to a processing function, for example one that calls an LLM. Next the answer is sent to `toJid`, the channel or DM to reply in, together with `accountId`. Finally the server acknowledges Zoom with a 200:

```javascript
const response = await processCommand(cmd);

await sendChatbotMessage(toJid, accountId, {
  body: [{ type: 'message', text: response }]
});

return res.status(200).json({ success: true });
```

These lines form the core of the guide's `bot_notification` handler, named `handleBotNotification`.